For a trial, an engineer gave six teammates one common secret so that their desktop apps could reach the company's model provider. Management now wants three hundred people on the same arrangement.

In Claude Desktop on 3P, where the app routes inference through a third-party provider, shared keys (a bearer token, service account key, or API key) are meant for a proof of concept with a single team. They don't give each user an identity at the provider.

The engineer has three other ways for users to authenticate: per-user sign-in inside the app, a credential helper, or the organization's own authenticating proxy or gateway. Per-user sign-in gives each user an identity at the provider. If the company manages settings in the Enterprise Admin Console, the shared secret can't come along, because the console doesn't offer static keys or bearer tokens.